The `cma-server` Service of self-hosted Claude Managed Agents on Kubernetes already sends traffic only to servers that are ready, so a load balancer or ingress that goes through the Service meets that requirement. A load balancer that reaches the server pods directly takes on the check itself. It must probe `/cma-server/readyz` on each pod and leave out any pod that returns `503`.